The `--push-outcome-on-release` flag makes a self-hosted Claude Code runner push to your git host, and that push skips the self-hosted Agent Proxy (public beta):

```
--push-outcome-on-release
```

Because the traffic doesn't go through the proxy, the runner egress rule, which restricts runners' outbound traffic, blocks it. A push to your git host from a lifecycle hook is blocked for the same reason. Have the session push its own work instead.